**A Bedrock 400 error that retries will not clear**

Some create-session failures for Claude Managed Agents on Amazon Bedrock (a beta API) persist however often the request is repeated. One of them occurs when the service does not support spend ceilings on the request: it returns a 400, and no session exists afterward. Dropping the ceiling and resending is a choice with a cost, because a session created that way is uncapped, and you should be willing to accept that first. The error in this case names the `budget` field.